Fatima maintains developer tooling for a nonprofit. She plans to read the GitHub repositories a Claude Tag setup can reach, edit the result and send it back, and she worries about erasing access that the read never showed her.

In Anthropic's beta organization API, the setup is a Bundle, and the write goes through Update Bundle Repositories:

```
POST /v1/organizations/claude_tag/bundles/{bundle_id}/repositories
```

A read omits access to a personal account's repositories and access that Claude's GitHub App cannot use now. The update leaves such unreturned access as it is, so her round trip does not erase it. One exception applies: adding `owner/*` removes access to a repository that Claude's GitHub App no longer reaches in that GitHub organization. Fatima keeps this in mind before adding such an entry.